To make driving its work easier and more concrete, one engineering team at Anthropic began creating rosters that codify which roles humans hold and which agents hold. Anthropic also describes daily codebase upkeep split among Claude agents, covering feedback triage, planning, code writing, change review and status reports. People set goals and review the output, and every agent keeps its own schedule and a clear task. Both descriptions appear in Anthropic's article "Building effective human-agent teams."